Someone building a Zoom integration with Claude needs a list of Zoom Tasks methods and paths that matches what Zoom itself publishes. One such list is generated from the `paths` object of the official Zoom API Hub OpenAPI document, so it mirrors Zoom's own description of the Tasks product area. That list, which describes itself as the authoritative endpoint inventory for Tasks, is `skills/rest-api/references/tasks.md`, found in the partner-built Zoom plugin inside the anthropics/knowledge-work-plugins repository on GitHub.